A cardiology office biller sees "resistant hypertension" in a physician's assessment. She finds a more specific code for it and plans to delete the usual hypertension code so the claim doesn't look duplicated. The `icd10-cm-skill` in Anthropic's Claude for Healthcare plugin says to keep both. Add-on codes accompany their base code and never replace it. Resistant hypertension, I1A.0, is assigned in addition to I10, and whenever an add-on is used the base code stays on the claim. Her claim should therefore carry I10 together with I1A.0. This differs from hedging, which the skill prohibits: it bans listing sibling codes or candidate alternatives for one diagnosis, but an add-on is meant to sit alongside its base code.